**Q: My understanding is that if a fundamental-rights assessment is required, the AIA from the aia-generation skill doesn't cover it. Correct?**

Correct. Section 6 of the default template in the aia-generation skill (ai-governance-legal plugin, anthropics/claude-for-legal) asks, regime by regime, whether a fundamental-rights impact assessment (FRIA) is required, such as under EU AI Act Art. 27 or a regime equivalent. If so, the FRIA "is a separate deliverable, not subsumed by this AIA", meaning the AI impact assessment.

Section 6 has one more conditional element. When the company's `AI role` is `Both`, meaning that it is a provider or builder as well as a deployer, this table is required:

```markdown
| Obligation | As provider | As deployer |
|---|---|---|
| [specific obligation + pinpoint cite] | [what applies / does not apply] | [what applies / does not apply] |
```